**What do I tell the team that runs our gateway?**

*All our Claude API traffic, from SDK apps and from `ant`, passes through an internal gateway that pulls the key out of `X-Api-Key`. What are our options for API version `2026-10-21`?*

There are two. The Anthropic SDKs and the `ant` CLI for `2026-10-21` send the API key as `Authorization: Bearer <key>`, so the first option is to change the gateway to use `Authorization`. The second is to leave the gateway alone and send the key in `X-Api-Key` yourself from each client.

The same choice applies to a proxy that sets `X-Api-Key` as well as one that reads it. Count CLI traffic too: a proxy or gateway that `ant` reaches through `--base-url` or `ANTHROPIC_BASE_URL` is affected. The Claude API behind the gateway accepts a key in either header.